A graduate student collecting Tennessee's Medicaid documents finds that some download easily from the command line while others fail, and wants to know which are which. According to the state Medicaid policy checklist in the fraud-detection skill of Anthropic's anthropics/healthcare repository, Tennessee's program, TennCare, is fully managed-care, and its material sits in three places with different access.

About 47 short policy PDFs, indexed at https://www.tn.gov/tenncare/policy-guidelines/policies.html, can be fetched with curl, the command-line download tool. The Rules, chapter 1200-13, are on tnsosfiles, hosted on S3, and return 403 errors, meaning the request is refused. Finally, 4 legacy TCMIS manuals sit behind an ASP dropdown menu.